**True or false: five claims about self-hosted Claude Managed Agents**

**"Anthropic runs the sandboxes."** False. In self-hosted Claude Managed Agents, you run the server, its database, and the sandboxes. Workers, which are programs that take work from the server, run the agent's shell and file tools in those sandboxes. Access comes through a request to your Anthropic account team.

**"Self-hosting keeps tool output inside my network."** False. Every model call sends the conversation so far to the inference provider, the service that answers those calls. That includes prompts, tool inputs, and tool results.

**"The server fetches web pages for the agent's web fetch tool."** False. Where the inference provider offers web search and web fetch, the provider runs them, and the server opens no connection for either. Both stay off until you turn on the web tools in the server's settings.

**"The ID headers reveal nothing about timing."** False. With the Claude API as provider, model calls carry up to three headers: `anthropic-managed-agents-session-id`, `anthropic-managed-agents-agent-id`, and `anthropic-managed-agents-environment-id`. The IDs contain no name and no content, but each one encodes the time when your server created it. Anthropic can use them to attribute usage to a session, an agent, or an environment.

**"The `cma-server` label is the same for everyone."** True. Model calls can carry `cma-server` in the request body as `metadata.user_id`, and every server uses that same value, so the label itself doesn't identify your deployment, your users, or your sessions. Where a call reaches Anthropic, the label lets Anthropic count usage of self-hosted Managed Agents even if a proxy removed the `User-Agent` header. On calls where the server sends the field, `inference.metadata.user_id` replaces the label with an identifier that you choose.